**Q: I traced a JSON problem to a bug in the old Jackson release we ship. Shouldn't the Anthropic Java SDK patch around it, since our version is in the supported range?**

Don't count on that. The SDK relies on Jackson for JSON serialization and deserialization and is compatible with version 2.13.4 or higher, but being compatible doesn't mean an older release is free of bugs. Older Jackson versions have bugs that can affect the SDK, and the SDK does not work around all of them. For those bugs, it expects you to upgrade Jackson.

The fix therefore belongs in your Maven or Gradle config. As a reference point, the version the SDK depends on by default is 2.19.4.